**Is there a model where MCP tunnels are already generally available?**

*I'd rather not build on a preview. If I choose a newer model like Claude Opus 5.6, do MCP tunnels count as stable there?*

No. MCP tunnels on Claude Platform, which connect a workspace to your private Model Context Protocol (MCP) servers, are in research preview on every model. The status belongs to the feature, so choosing `claude-opus-5-6`, `claude-sonnet-5-6` or `claude-haiku-5-5` makes no difference, and no model offers tunnels at a more mature stage.

Research preview has concrete terms here. Tunnels are provided "as-is" with no uptime, support or continuity commitment, they depend on Cloudflare for the underlying transport, and Anthropic may modify or discontinue them at any time. Access is requested at https://claude.com/form/mcp-tunnels.